**Reading `result.type` together with `stop_reason` in Claude API batches**

`result.type` in a Claude API batch result is `"succeeded"` for a refused request, not errored. The refusal is recorded one level down, in the result's message:

| Field | Value for a refused request |
| --- | --- |
| `result.type` | `"succeeded"` |
| The message's `stop_reason` | `"refusal"` |
| The message's `stop_details` | The same object as outside a batch |

Processing a batch correctly means reading the message's `stop_reason` on each succeeded result before using its output.